# Worked example: one account, two organizations, and "Browser extension is not connected"

Priya's claude.ai account belongs to two organizations. She signs in to Claude Code with `/login`, starts `claude --chrome`, and asks Claude to open her web app. Claude's browser tools return "Browser extension is not connected".

**Listing the causes.** In Claude Code's Chrome integration, this message has three possible sources:

1. The Claude in Chrome extension isn't installed and running in Chrome.
2. The extension is signed in to a different claude.ai account or organization than Claude Code.
3. The organization's IP allowlist rejects the connection to `bridge.claudeusercontent.com`.

Priya's extension is installed and running, and both sides use her account. A matching account isn't enough, though. For someone in more than one organization, the extension and Claude Code must also be signed in to the same organization.

**Checking Claude Code's side.** At the Claude Code prompt she runs:

```text
/status
```

The `Organization` row shows which organization Claude Code is using.

**Trying the fixes that lose nothing.** Logging out of the extension discards the shortcuts and scheduled tasks saved in it, so Priya leaves that step for last. She restarts Chrome and Claude Code, then runs `/chrome` to reconnect. Had her organization used IP allowlisting, a persisting error would also have sent her to check whether the allowlist blocks `bridge.claudeusercontent.com`. It doesn't use allowlisting, and the error remains.

**Switching the extension's organization.** Priya accepts the loss of her saved shortcuts and scheduled tasks. She logs out in the extension's settings, logs in again, and selects the organization that `/status` displayed.